Grant deadlines for a community arts charity are scattered across funders' public pages, and the agent built to collect them has both of its web tools switched off. This job, as described, needs the web, which is the condition for turning them on in Claude Managed Agents. Set `enabled: true` on the named `web_fetch` and `web_search` entries in the `configs` array of `agent_toolset_20260401`, in the `tools` passed to `client.beta.agents.create` in the TypeScript SDK:

```typescript
{
  type: "agent_toolset_20260401",
  default_config: { enabled: true, permission_policy: { type: "auto" } },
  configs: [
    { name: "web_fetch", enabled: true },
    { name: "web_search", enabled: true },
  ],
}
```

The charity's other agent, an all-round office helper, is different. A general-purpose or open-ended job keeps both tools at `enabled: false`, and the developer tells the staff how to switch them on. With the `auto` policy, a call can pause for approval; answer `deny` when the run is unattended.